An expired TLS certificate left a furniture-repair booking service unable to accept Anthropic's alerts for most of a weekend. The company uses three of its own encryption keys with Claude, and nobody knows whether one of them failed in that time.

The alerts are organization webhook events, in beta on the Claude API. Anthropic drops an event after all of its retries fail and doesn't say so. Once the team has confirmed that the endpoint's `state` is still `enabled`, the catch-up for customer-managed encryption keys has two steps: list the organization's keys, then validate each one. When no event was received for a key and its validation returns `success`, that key needs no further checks. The exception is failing Messages API requests, in which case a `success` doesn't end the investigation.